**From wallet card to sponsor: the path of a non-serious adverse event**

A participant with a new symptom is instructed to report it at once, and a wallet card carries a 24/7 contact number for doing so. Within 24 hours of learning of the event, the site enters it in the participant's medical record (source documentation) and in the electronic Case Report Form, or eCRF. If it is non-serious, it travels to the sponsor in a scheduled data transmission, typically weekly or monthly, where the data is watched for trends and signals. This path is set out in Section 8.3.5, Adverse Event Reporting, of Anthropic's clinical trial protocol skill.